**Prompt Review: A Competitor Analysis Prompt for Claude**

*Submitted format instruction:*

```text
For each competitor, give the name, a short overview, strengths,
weaknesses, opportunities, threats and a brief strategy. Be consistent.
```

*Comment 1: Show the format.* This instruction describes the output in the abstract. When the goal is consistent output from Claude, a sample of the result is the more effective tool. Please replace the description with a template.

*Comment 2: Use nested XML for the grouping.* Four of these fields form a SWOT analysis (strengths, weaknesses, opportunities, threats), and a template can express that by nesting them inside a `<swot>` element. The outer `<competitor>` element then holds `<name>`, `<overview>`, `<swot>` and `<strategy>`.

*Comment 3: Replace "short" and "brief."* Neither word gives a target. The placeholder text in each field of a template can state the length and style that you want there, for instance a word count or a bulleted list.

*Suggested replacement, taken from Anthropic's market intelligence prompt:*

```text
Output following this example format:

<competitor>
  <name>Rival Inc</name>
  <overview>A 50-word summary.</overview>
  <swot>
    <strengths>- Bullet points</strengths>
    <weaknesses>- Bullet points</weaknesses>
    <opportunities>- Bullet points</opportunities>
    <threats>- Bullet points</threats>
  </swot>
  <strategy>A 30-word strategic response.</strategy>
</competitor>
```

*Comment 4: One block is enough.* You do not need to repeat the template for each company. In Anthropic's example, the single Rival Inc block was followed by a request to analyze AcmeGiant and AcmeDataCo, and the reply contained a separate block for each company with the same elements in the same order.